Enabling the P-384 curve and ECDHE cipher suites with AES-GCM, while leaving existing suites on, is one of the HTTPS fixes for the Claude Desktop older-servers change in Claude for Government and Claude Desktop on third-party (3P). A certificate with a DSA key must also be swapped for an ECDSA or RSA one. Before touching the server, rule out a wrong port and a blocking firewall or proxy. This fix is for servers where the following check prints `Cipher is (NONE)`, and the check is repeated after each change:

```bash
openssl s_client -connect git.example.com:443 \
  -cipher ECDHE+AESGCM -groups P-256:P-384:P-521 \
  </dev/null 2>&1 | grep -E 'Cipher is|sigalg'
```